Getting the API request for a visually configured agent is a matter of copying it. In Claude Managed Agents (beta), the request that matches the configuration is shown during setup, ready to be pasted into a program when the developer is happy with the settings. This equivalent API request is provided by the agent builder in the Claude Console.